Because the elements of a cause of action depend on the jurisdiction, a generic template cannot be the final word on them. The controlling pattern jury instruction, such as CACI, NYPJI or a federal circuit pattern charge, or the controlling statute, governs, and the template library serves as a baseline only. This guardrail is written into `/claim-chart`, the element chart skill in the litigation-legal plugin of Anthropic's claude-for-legal GitHub repository.